To find out whether your own transcript store behaves the way the Claude Agent SDK for Python's `SessionStore` protocol requires, write a pytest test marked `@pytest.mark.anyio` that hands a store-building lambda to the SDK's harness. Here `MyStore` stands for your copied or custom adapter:

```python
import pytest
from claude_agent_sdk.testing import run_session_store_conformance

@pytest.mark.anyio
async def test_my_store_conformance():
    await run_session_store_conformance(lambda: MyStore(...))
```

The check shows that the adapter is correct and says nothing about how resilient it is under traffic, so a separate load test under expected throughput is still needed. The harness is named `run_session_store_conformance`.